**Glossary: the vocabulary of Claude task budgets**

**Agentic loop.** The sequence of Messages API requests in which Claude thinks, calls tools and reads tool results before it delivers final output and waits for the next human message.

**Task budget.** A token allowance for that whole loop, sent as `output_config.task_budget`. The feature is in beta on the Messages API and needs the header `task-budgets-2026-03-13` and a supported model, such as Claude Opus 5.6, Claude Sonnet 5.6 or Claude Haiku 5.5. Claude Code, Cowork and Claude Managed Agents do not have it.

**Session budget.** The way to cap spend in Claude Managed Agents, where task budgets are unavailable. Its amount is in cents, so "500" means $5.

**Advisory.** The status of a task budget: a hint, with no hard stop behind it. Claude Opus 5.6, like any supported model, may now and then go over when cutting an action short would disrupt more than completing it.

**`total`.** The number of tokens granted for the loop. Every supported model shares one floor of 20,000, and a lower number returns a 400 error. The field is `taskBudget.total` in the Java and PHP SDKs and `TaskBudget.Total` in C# and Go.

**`max_tokens`.** The enforced limit on tokens generated in one request. A response that reaches it is cut off with `stop_reason: "max_tokens"`. Combine a reasonable value with a task budget when cost or latency needs a firm ceiling, and use at least 64k at `xhigh` or `max` effort so each request has room for thinking and action.

**Effort.** The parameter for depth of reasoning on each step. It complements the task budget, which governs breadth, meaning the total work across the loop.

**Adaptive thinking.** The mode in which Claude decides when and how much to think. Thinking tokens are charged to the task budget, so this thinking shrinks as the budget drains.